**Q: I came across something called Check in the Claude marketplace. What is it, and what would I do with it?**

Check is a US payroll infrastructure platform. Its listing in the Claude marketplace on claude.com sums up its purpose as "Run payroll, manage workers, and file taxes via Check" and carries an "Add to Claude" link. What gets added is a server that connects Claude to the Check Payroll API, so those three jobs (running payroll, managing workers and filing taxes) can be done from Claude, with Check as the platform behind them.